The `messages` array shrinks to one entry in an Inference hooks tool call frame (`type` `"tool_call"`, Claude Enterprise only): the `assistant` message Claude has just produced. Its content is any `text` blocks plus a `tool_use` block for each listed call, in the model's order. History is absent since the prompt frame sent before that model call included it. Because the protocol may later place earlier messages ahead of this one, read from the end, as in this Python:

```python
calls = [b for b in frame["messages"][-1]["content"] if b["type"] == "tool_use"]
```